A Zoom Video SDK error numbered between 1001 and 1005 concerns authentication. Missing credentials need to be supplied when the code is 1002, Auth_Empty_Key_or_Secret, and credentials need verifying when it is 1003, Auth_Wrong_Key_or_Secret. The JWT token is the thing to inspect for 1001, Auth_Error, while the SDK version is the thing to inspect for 1004, Auth_DoesNot_Support_SDK. Only 1005, Auth_Disable_SDK, sends the developer to Zoom support. The Windows troubleshooting guide in Claude's Zoom plugin groups these under the heading "Auth Errors (1000+)".